Twelve protocol sections are produced by three instruction files: sections 1-6 by `references/02-protocol-foundation.md` in Step 2, sections 7-8 by `references/03-protocol-intervention.md` in Step 3, and sections 9-12 by `references/04-protocol-operations.md` in Step 4. Ahead of them come `references/00-initialize-intervention.md` for Step 0 and `references/01-research-protocols.md` for Step 1. Final concatenation follows in Step 5 through `references/05-concatenate-protocol.md`. Together these six files form the step-to-file mapping of the clinical-trial-protocol-skill in the anthropics/life-sciences repository.